A graduate student maintains an open-source data-cleaning library. On some days she wants a full check of everything in the project, and on others she only wants to know whether the forty lines she just wrote are safe before she commits them. The Claude Security plugin for Claude Code, released in beta according to Anthropic's Jul 22, 2026 changelog, handles both. It can check a whole codebase, or only the user's changes before they commit. She also contributes to a second project that someone else owns and asks whether that one qualifies. Anthropic says the plugin works on any repository the user can clone, so the test is whether she can clone it to her machine.